Volunteers at an astronomy club chat with a stargazing planner built on Claude Haiku 5.5. After the night's observing list is done, the planner drops to less effort for small talk about eyepieces. Its developer assumes the drop wears off after one answer and appends the same instruction ahead of every turn.

The repetition is unnecessary. A level set through per-message effort (beta, header `mid-conversation-output-config-2026-07-01`) holds from its starting turn until a later message changes it. One message covers all the small talk, provided it stays in place on later requests:

```json
{"role": "system", "content": [], "output_config": {"effort": "low"}}
```

When a member asks for a new observing list, the planner appends a second such message with `"effort": "high"`. On Claude Haiku 5.5, these changes fail with a 400 error under `thinking: {"type": "disabled"}`.